With `deletion_protection` set to `true`, a Claude Tag channel resource in Terraform can't get through the plan for any action that would destroy it. Those actions are running `terraform destroy`, deleting the resource block, and changing the `slack` argument, which holds Slack's workspace and channel IDs. You don't need to turn the protection on yourself: it's the default, and imported channels get it too. The resource, `anthropic_beta_claude_tag_slack_channel`, works against the beta Claude Tag API, which is for Claude Enterprise organizations only.